**Timeline: A Format Preference from Onboarding to a Finished Proposal**

This sequence traces the document format preference in Anthropic's Small Business plugin, as laid out in `small-business/shared/document-format.md`, through a run of the `proposal-builder` skill.

**1. Onboarding.** The owner sets the preference once, during the `smb-onboard` skill. It is kept in the Cowork session memory directory as the `Output preference` line within the `## Business context` block, whose format `skills/smb-onboard/reference/onboard-checklist.md` defines.

**2. A skill finds it missing.** If the preference is still unset when a governed skill runs, Claude is instructed to ask one brief question and write the answer to that same line, so the owner is never asked again. The work does not wait: an owner who is mid-task and prefers to answer later gets an HTML artifact, a styled page in the conversation, for that run.

**3. Step 5 of `proposal-builder`.** Here the preference takes effect. The HTML artifact is always offered, while DOCX and PDF appear only if the preference calls for them.

**4. Delivery through a connector.** A connector links Claude to an outside tool. With `notion` stored, the document is created as a page through the Notion connector, in a destination the owner names, and no existing page is overwritten. With `canva` stored, the Canva connector creates a Canva Doc as a new, date-named design each run, with content placed verbatim and no tables, charts or links. The write rules for both, and Canva's limits, come from `shared/artifact-style.md`.

**5. A missing connection.** When Notion or Canva is the preference but is not connected for that run, Claude is told to mention this and fall back to the HTML artifact rather than hold up the deliverable.